**Code review: choosing download targets from Compliance API messages (Python)**

This function belongs to an exporter for a Claude Enterprise organization. It receives one parsed element of `chat_messages` from the Compliance API's Get chat messages endpoint and returns pairs of a label and an ID. The label later selects the content endpoint to call.

```python
def downloads(message):
    out = []
    for e in message["files"] + message["generated_files"]:
        if e["id"].startswith("claude_gen_file_"):
            out.append(("generated_files", e["id"]))
        else:
            out.append(("files", e["id"]))
    for a in message["artifacts"]:
        out.append(("artifacts", a["id"]))
    return out
```

**Null arrays.** Besides `id`, `role`, `created_at` and `content`, a message has `files`, `generated_files` and `artifacts`, and each of those three may be `null`. Adding or iterating over `None` crashes this code.

**Routing by prefix.** IDs should be handled as opaque strings for downloads and metadata lookups. A `generated_files` entry can have an ID like `claude_gen_file_01TbR8wAcCeFhJkLnPqStUvX` or like `claude_file_01Qm7RzKdTgWnYbVx3HcLpE5`, and the second would be misrouted here. The array that supplied the ID decides the endpoint. Prefixes are significant only when deleting files that Claude gave a user.

**Wrong artifact identifier.** File entries are downloaded by `id`, but artifact content is requested by `version_id`. One artifact `id` can span several assistant turns, and each revision gets its own `version_id`.

The corrected version:

```python
def downloads(message):
    out = []
    for source in ("files", "generated_files"):
        for e in message.get(source) or []:
            out.append((source, e["id"]))
    for a in message.get("artifacts") or []:
        out.append(("artifacts", a["version_id"]))
    return out
```